**Isn't the Okta login always the person's email address? I figured any identity field would work for Claude.**

Not always, and the choice matters because Claude requires an exact string match between the SCIM-provisioned email and the single sign-on (SSO) email. Three Okta fields come up for Enterprise plans and Console organizations using SCIM provisioning:

- `user.login` may hold a plain username such as `testuser1` instead of an email. It is the default SCIM `userName` mapping and is sometimes used as the NameID.
- `user.email` is the recommended SAML/OIDC email claim.
- `appuser.email` is an app-level override of the user's email, used in custom app-level attribute mapping. It can override user profile values.

A common mismatch is SCIM using `user.login` while SAML sends `user.email`.